`annotations.title` on a `Tool` is the exception to the display-name fallback in the Model Context Protocol (MCP) schema, version 2026-07-28. The general rule, which applies to types such as `ResourceTemplate`, says that `name` should be shown when the human-readable `title` is not provided. For a `Tool` with no `title`, a client should give `annotations.title` precedence over `name` if that annotation is present.